**Launcher results in the resume log line**

`install_lacks_launcher`, `host_goes_by_launcher` and `launcher_file` share one meaning in Claude Desktop's `main.log`: the SSH host has a launcher that locates Claude Code itself. `launcher_not_told` is different. It means that the host's managed settings can't be read, the launcher that they name can't be used, or the host gave no answer about it. For a Linux or macOS host, these words end the line `[SSH] Whether conversations on <host> may be resumed here:`, which is worded differently before version 18.19841.0.